**I'd like to try GraphQL with Zoom. I assume it lives under `/v2/` like the REST endpoints, and that one query counts as one call however much I ask for?**

Both assumptions are mistaken. Zoom's GraphQL API, which the Zoom plugin's `build-zoom-rest-api-app` skill labels as beta, is served at `/v3/graphql` and not under `/v2/`. It is a single endpoint, and it uses cursor-based pagination. Rate limits apply per field, with each field counting as one REST-equivalent call. Combining several fields into one GraphQL query therefore does not reduce them to a single call for rate-limit purposes, and you should budget your quota by field.